One page is the target length for a Business Pulse report and two pages is the limit, with prose to be tightened if any part balloons. Inside those pages, a US owner sees "Apr 14" in running text while owners in most other countries see "14 Apr", and metadata carries the ISO form "2026-04-14". A trend is shown to one decimal place ("▲ 8.3%"), whereas percentages elsewhere are whole numbers. Anthropic's Small Business plugin lists these as formatting rules in the output template of its business-pulse skill.